**Q: What does an eval pipeline for a Claude prompt actually hand back to me?**

Measurable scores. A prompt evaluation pipeline is automated testing that you run your prompt through, and the scores it produces tell you how well the prompt handles a variety of inputs.

Those scores replace two weaker sources of confidence. One is gut feeling, the sense that a response looks about right. The other is limited manual testing, where you try a few inputs of your own and stop there. With scores you have objective data about the prompt's performance, and that data becomes the basis for deciding what to change next.